Last year an elevator maintenance firm acquired a competitor, and its engineers now hold credentials for both companies' AWS accounts. The team behind the service-log summarizer keeps a sticky note on the monitor: "Check which account you're in before applying."

The Anthropic Terraform provider does that check itself through `aws_account_id`, the ID of the AWS account that the configuration is meant for. The argument is required on both Claude Platform on AWS (`platform = "aws"`) and Claude Managed Agents on Amazon Bedrock (`platform = "bedrock"`). The provider stops unless its AWS credentials belong to that account:

```hcl
provider "anthropic" {
  platform       = "aws"
  aws_region     = "us-west-2"
  aws_account_id = "123456789012"
  workspace_id   = "wrkspc_01AbCdEf23GhIj"
}
```

An engineer signed in to the other company's account gets a stopped run. The check applies whether the credentials come from the default AWS credential provider chain or from the profile in `aws_profile`.